How strict should automated moderation be, and which cases deserve a human reviewer? A platform using Claude can answer those questions separately for each degree of severity. It might stop high-risk queries automatically, while accounts that accumulate many medium-risk queries go to human reviewers. Tuning of this kind becomes possible once the developer creates multiple categories for different risk levels, in place of treating content moderation as binary classification.